**Q: I changed some column widths in the S&P Global funding-digest deals table. How should I position it on the slide now?**

Recenter it. The funding-digest skill in the S&P Global plugin (anthropics/financial-services repository) tells Claude to center the table horizontally and never left-align it to the slide edge. The formula is `x = (slideWidth - tableWidth) / 2`. With the skill's 16:9 width of 13.33", a 12" table gets `x = 0.67` and a 12.5" table about 0.42".

```javascript
const SLIDE_W = 13.33; // 16:9 slide width
const TABLE_W = 12.5;  // total table width (sum of all column widths)
const TABLE_X = (SLIDE_W - TABLE_W) / 2; // ≈ 0.42"
```

`TABLE_X` is passed as `x` to `slide.addTable`. Whenever the column widths in the `colW` option change, recompute `TABLE_X` as `(SLIDE_W - sum(colW)) / 2`.